The multi-agent-swarm and ralph-loop hook scripts, both parts of Claude Code plugins, read one frontmatter field at a time with a short pipeline. `grep` finds the line that starts with the field name, and `sed` removes the name and the spaces after the colon. For string fields such as `agent_name` and `completion_promise`, a further `sed` strips surrounding double quotes. `FRONTMATTER` holds the YAML lines already extracted from the settings file.

```bash
AGENT_NAME=$(echo "$FRONTMATTER" | grep '^agent_name:' | sed 's/agent_name: *//' | sed 's/^"\(.*\)"$/\1/')
ENABLED=$(echo "$FRONTMATTER" | grep '^enabled:' | sed 's/enabled: *//')
```